Scale, Build and Start are the usage tiers that set how often Claude token counting can be called. Token counting estimates a request's input tokens through `messages/count_tokens` and carries no charge, but each tier caps its requests per minute (RPM).

| Usage tier | Token counting RPM |
| --- | --- |
| Scale | 20,000 |
| Build | 10,000 |
| Start | 5,000 |

Higher limits can be requested when a tier's figure is too low for the workload.